Could this flaw make the scores actively mislead, or does it merely make them noisier or less general while the conclusion stands? That question decides where a defect goes when an evaluation of a Claude prompt or model is checked for soundness. A train/test split chosen by baseline score is likely to mislead, so it is reported ahead of anything that leaves the verdict intact. The two answers correspond to the first and second severity levels of an eval health audit.